A platform name, a Google Cloud project and a workspace are what Terraform must be told in order to reach Claude Models on Google Cloud (Anthropic managed). All three go in the `anthropic` provider block of the beta Anthropic Terraform provider. An organization ID or a profile is refused there, the cloud's credentials are used, and fewer resources are supported. The arguments, shown with values from declared variables, are `platform = "google_cloud"`, `google_cloud_project` and `workspace_id`:

```hcl
platform             = "google_cloud"
google_cloud_project = var.google_cloud_project
workspace_id         = var.workspace_id
```